**Q: I'm building a computer use agent on Claude. My system prompt and tool definitions never change, so I put all my cache breakpoints there. That's the safest setup, right?**

It wastes most of them. A cache breakpoint marks a position in the prompt for prompt caching, and the Claude API supports four in total. Anthropic's May 13, 2026 article "Best practices for computer and browser use with Claude" says caching only helps when breakpoints land on content that recurs across turns. A stable prefix such as the system prompt and tool definitions never invalidates, so a single breakpoint covers it. Stacking all four there gains nothing extra, and Anthropic says the other three are better spent on recent history.